**Putting a workspace on, or taking it off, a telemetry destination's list**

An organization that has registered an OpenTelemetry destination with the Claude API can edit that destination's workspace list one workspace at a time. The beta Organization endpoints use a single path for both changes, and the HTTP method decides the action: `POST` for adding, `DELETE` for removing.

```
/v1/organizations/telemetry_destinations/{destination_id}/workspaces/{workspace_id}
```

To check the result, the caller drops the workspace ID and reads the whole list, in which the most recent entry comes first:

```
GET /v1/organizations/telemetry_destinations/{destination_id}/workspaces
```